An online furniture store's assistant on Claude Sonnet 5.5 handles brief order lookups and lengthy room-design chats. Its engineer finished repairing history edits and drafted a summary with one overall score, before and after.

The three-arm protocol calls for more detail. It validates a preserved-thinking migration, meaning the work of keeping replayed `thinking` blocks valid on models such as Claude Sonnet 5.5, against the project's eval on frozen inputs. Arm 1 is the existing score, Arm 2 the unfixed harness with `drop_block` set, and Arm 3 the fixed harness with `drop_block` set.

Results go side by side for each traffic class, here order lookups and design chats. Each class shows three eval scores, the token usage, and two drop counts, which come from the `drop_block` runs, Arm 2 and Arm 3. Drops are counted as new blocks per conversation, since a stale block fails again on every replay.